An identity-aware access proxy puts access control in front of internal services, requiring a verified device and multi-factor authentication (MFA), without fundamentally changing the architecture of those services. Anthropic suggests it in "Preparing your security program for AI-accelerated offense" while acknowledging that full zero trust is a multi-year program. According to the guidance, each major cloud provider offers a native option, and several open-source and commercial alternatives exist for on-premises or multi-cloud environments.